An SBOM (software bill of materials) lists the components that a piece of software is built from. For local Model Context Protocol (MCP) servers, SBOMs matter most when an SDK inside those servers is found to be vulnerable. They let an organization answer "which of our machines run something built on the affected SDK version" in minutes instead of days. An SBOM is also one of the recommended criteria for adding a server to an organization's allowlist.